**Who do I talk to if I need to create dreams faster than the limits allow?**

Contact support at https://support.claude.com; that's the route to higher limits. While dreams in Claude Managed Agents are in research preview, dream creation falls under the default rate limits. A dream is the asynchronous job that takes one memory store and 1 to 100 past sessions and writes a new, reorganized store. Keep the two requests apart: access to the preview is requested at https://claude.com/form/claude-managed-agents, and support handles higher limits.